**Choosing the model for the Sentry triage agent**

To pick which model the Sentry triage agent uses in the claude-quickstarts version of Sentry × Claude Managed Agents, set the `model` field in `agents/sentry-triage/agent.yaml`, the file that defines the agent. This is one of two changes made when the example left anthropics/claude-cookbooks. Anyone who set up the earlier version may remember a different mechanism, which no longer exists after the move: the `COOKBOOK_MODEL` override.